From 10-15 steps to 100+ steps: that is how far completed workflows grew on one coding platform once Claude had full access to virtual machines, as reported in an Anthropic case study that does not give the Claude version. The agents went on to handle payment processing, real-time updates and WebSockets, produce full-stack applications whose frontend and backend architectures were separate, and correct their own errors automatically. The platform was Emergent.